**Is `anthropic-version` mandatory when I list service accounts on the Claude API, and what value should I put there?**

For the List Service Accounts endpoint, `GET /v1/organizations/service_accounts`, `anthropic-version` is an optional string header. Anthropic's example request includes it with the value `2026-10-21`:

```bash
curl https://api.anthropic.com/v1/organizations/service_accounts \
    -H 'anthropic-version: 2026-10-21' \
    -H "Authorization: Bearer $ANTHROPIC_API_KEY"
```

What you can't skip is the credential. The Bearer value has to be an OAuth access token with the `org:admin` scope, obtained from `ant auth login --scope org:admin` or a workload identity federation rule. Admin API keys are not accepted here.